**Q: Does the `ant` command-line tool for Claude Platform only work after a browser sign-in? A colleague told me `ant auth login` is mandatory.**

It isn't mandatory. `ant auth login` is one of several credential sources, and an API key is another. The CLI looks for the key in the `ANTHROPIC_API_KEY` environment variable. Keys look like `sk-ant-api03-...`, and you get one from the Claude Console at https://platform.claude.com/keys/api-keys.

```bash
export ANTHROPIC_API_KEY=sk-ant-api03-...
ant models list
```

While the variable is set, it outranks the CLI's active profile (a stored sign-in). If you signed in through the browser earlier, requests use the key unless you name a profile with `--profile` on the latest `ant`.